Shortening a session ID for display, for example by dropping the `sesn_` at the front of `sesn_011CZx...`, yields a value that should not be used to list a Claude Managed Agents (beta) session's files. The Files API checks the prefix of the value it is given. Whatever `sessions.create()` returned has to be sent exactly as is in the list filter, which is `scope_id` in the SDKs, `?scope_id=<session_id>` over REST and `--scope-id` in the `ant` CLI.